# Troubleshooting: `/workspace` files are missing after a Compose rollback

**Applies to:** self-hosted Claude Managed Agents on Docker Compose, rolled back to release 0.16.x or earlier.

**Symptom.** Files that a session wrote before the rollback no longer appear in `/workspace`. Files that the agent writes now vanish when the sandbox stops.

**Cause.** Session volumes are the on-disk storage behind a session's `/workspace` files. Releases 0.16.x and earlier don't mount them. The earlier files are therefore out of the session's view, and new files live only as long as the sandbox runs.

**Getting the earlier files back.** The volumes remain on disk, so you can copy the files out of them. What the next upgrade does depends on the session:

| Session | Result of upgrading again |
| --- | --- |
| Archived, deleted, or lost in a database restore | The upgrade deletes its volume |
| Any other session | Files return to `/workspace` as they were before the rollback |

Copy the volumes in the first row before you upgrade. Turning off idle cleanup, the feature that removes files from long-idle sessions, doesn't protect them, because the upgrade deletes them regardless of that setting.

**Related setting.** Releases 0.16.x and earlier fall within the range, 0.17.x or earlier, where idle cleanup has to stay off until you upgrade again. Leave `CMA_SANDBOX_WORKSPACE_KEEP=0` in place in the meantime.